# Design note: where each capability of a project assistant belongs

We are configuring a Claude Managed Agents agent that edits code, works with GitHub and Asana, follows our team's conventions and passes some work to other agents. Four optional fields of `agents.create()` cover these needs.

**Editing code and calling our own functions: `tools`.** The pre-built Claude Agent tools come in through `agent_toolset_20260401`. Functions that our application supplies are declared as custom client-side tools. The third kind of entry is `mcp_toolset`, for MCP tools. All three kinds share one array, capped at 256 entries.

**GitHub and Asana: `mcp_servers`.** MCP server connections give the agent standardized third-party capabilities, and both services fit that description. An agent can define up to 20 servers, and no two may share a name, so any further connection we add needs a distinct one.

**Team conventions: `skills`.** Skills provide customized "best-practices" context with progressive disclosure, which suits our written guidance on how work should be done. The limit is 500 skills per agent.

**Handing off work: `multiagent`.** This field names the roster of agents the assistant is allowed to delegate to. Its shape is:

```
{type: "multiagent_20261001", subagents: {type: "enabled", predefined_agents: [...]}, workflows: {type: "enabled"}}
```

The permitted agents go in `predefined_agents`. The same object governs dynamic workflows, which stay on unless we disable them, so switching them off would be an explicit choice in this configuration.